A scrum master at a company formed by a merger looks after teams that never agreed on where to keep their tickets. Some use Linear, others Jira, and one small group uses ClickUp. He wants to know how far the Engineering plugin in Anthropic's knowledge-work-plugins repository covers them.

Ticket tools belong to the plugin's Project tracker category, whose placeholder in plugin files is `~~project tracker`. Three MCP servers are included for it: Linear, Asana and Atlassian (Jira/Confluence). Shortcut and ClickUp are listed as other options.

The Linear and Jira teams are matched by included servers, Jira through the Atlassian one. The ClickUp group would connect an MCP server for ClickUp instead. Because the plugin writes its workflows against the category rather than a product, any project tracker MCP server works in that slot.